# Questions and answers: "user", "project" and "local" in the TypeScript Agent SDK

The same three words appear in several TypeScript Agent SDK types, each time with a different job.

**What do they mean in `SettingSource`?**
They identify settings files. `'user'` is the global file `~/.claude/settings.json`. `'project'` is `.claude/settings.json`, which is shared and version controlled. `'local'` is `.claude/settings.local.json`, which becomes gitignored when Claude Code saves a setting to it.

**Which of those files load if `settingSources` is not passed?**
All three. With the option omitted or `undefined`, `query()` matches the Claude Code CLI's filesystem settings. Some inputs are read no matter how the option is set.

**What does `memory: "project"` select?**
`memory` is a field of `AgentDefinition`, the configuration type for a subagent defined in code. It picks that agent's memory source from `'user'`, `'project'` or `'local'`. The neighboring `effort` field has its own vocabulary: an integer, or `"low"`, `"medium"`, `"high"`, `"xhigh"` or `"max"` for the reasoning effort level.

**Where do the words matter for MCP servers?**
In `AgentMcpServerSpec`, which describes a single MCP server for a subagent:

```typescript
type AgentMcpServerSpec = string | Record<string, McpServerConfigForProcessTransport>;
```

The string form is the name of a server configured at local, project or user scope. The record form pairs one server name with a config, which can be an `McpStdioServerConfig`, `McpSSEServerConfig`, `McpHttpServerConfig` or `McpSdkServerConfig`. A `createSdkMcpServer()` server should go in `mcpServers` on `Options` instead.